Priya joined a wealth firm as a junior associate a month ago. Her manager asked her to draft a pitch for a prospective client, and she is unsure whether to start with slides, numbers or questions.

The investment-proposal skill in the anthropics/financial-services repository, inside the meeting-prep-agent plugin, sets an order of four steps. Step 1, Prospect Context, gathers facts about the person, such as assets, goals and risk tolerance. Step 2, Proposal Structure, builds six sections running from About Our Firm to Getting Started. Step 3, Customization, adjusts the proposal to the prospect, for example by matching the tone. Step 4, Output, produces the slide deck, a PDF and a one-page summary. For Priya, the questions come first and the slides come last.